The AWS account hosting an Enterprise Frontier Safeguards (EFS, in beta) customer-owned storage bucket deserves a look at who else works in it. Either of two kinds of permission is enough to reach the data: the ability to create IAM roles, or wide Amazon S3 and AWS KMS permissions. A person holding one of them can read your Transcripts and Safety Case files, delete files, and cut off Anthropic's access.